**The `prompt` field in `UserPromptSubmit` input**

`prompt` is the field that carries the submitted text to a Claude Code `UserPromptSubmit` hook, alongside the common input fields. Pasted content that collapsed to a `[Pasted text #N]` placeholder is delivered expanded in place. Where Claude Code marks pasted text for Claude, the expanded content sits between a `<pasted_content id="…">` line and a `</pasted_content id="…">` line, which a parsing hook must account for.

```json
{
  "session_id": "abc123",
  "transcript_path": "/Users/.../.claude/projects/.../00893aaf-19fa-41d2-8238-13269b9b3ca0.jsonl",
  "cwd": "/Users/...",
  "permission_mode": "default",
  "hook_event_name": "UserPromptSubmit",
  "prompt": "Write a function to calculate the factorial of a number"
}
```